**"No access," "Can view" and "Can manage" in Claude Enterprise**

"No access," "Can view" and "Can manage" are the three levels for each admin area, such as Billing or Analytics, on a Claude Enterprise custom role. With "No access," the member doesn't see the area in organization settings. "Can view" gives read-only access. "Can manage" gives full read and write access and includes view access. A level covers its whole area: the role receives all of View or all of Manage, and individual pages or settings can't be granted or restricted.